**Version header for listing RBAC Groups: required? What value?**

*Short one. `anthropic-version` on the RBAC Groups list call. Must I send it, and what goes in it?*

For List RBAC Groups (`GET /v1/organizations/rbac_groups`), `anthropic-version` is an optional header whose value is a string. The reference example for this endpoint includes it with the value `2026-10-21`:

```bash
curl https://api.anthropic.com/v1/organizations/rbac_groups \
    -H 'anthropic-version: 2026-10-21' \
    -H "Authorization: Bearer $ANTHROPIC_API_KEY"
```

To match that example, write the header exactly as `anthropic-version: 2026-10-21`. The endpoint belongs to the beta organization part of the Claude API, it lists the RBAC Groups in the Claude Enterprise tenant, and only Claude Enterprise organizations can use it.